Three tickets sit unassigned on a team's board. Slow database queries need tuning, but the only free developer is Jonas, who builds interfaces. A sluggish page needs fixing, and Leila, who has time, works on servers. Infrastructure automation is overdue, and the newest hire is junior.

Anthropic's article on the benefits of agentic coding, where AI agents execute development tasks autonomously, argues that mismatches like these matter less than they used to. It gives exactly these cases: someone who is primarily a frontend developer can optimize database queries, a backend specialist can improve UI performance, and a junior developer can tackle infrastructure automation. The article's conclusion is that "the barrier to contributing across the full stack drops significantly," because tasks needing deep expertise become achievable with Claude as a thinking partner. On that argument, the lead could assign all three tickets to the people already available.